For each event, a catering kitchen's prep assistant reads a client's email pasted as text, the venue's PDF brochure and a menu split into courses. Chefs keep asking which of the three a given statement came from.

The Claude API citations feature answers that inside every citation. `document_index` is a number identifying the cited document, and `document_title` gives its title. A single response can draw on documents of all three types, and each one is cited in its own format. For instance, a plain text document at `document_index` 0 yields `char_location` citations, a PDF at `document_index` 1 yields `page_location` citations, and a custom content document (a list of blocks chosen by the developer) at `document_index` 2 yields `content_block_location` citations.

The assistant can set each document block's `title`, for example "Client email", show `document_title` as the label chefs read, and use `document_index` to open the matching item.